File checks extend inference hooks, the Claude Enterprise feature in which a server hosted by the organization checks content against policy. With file checks in use, that server can also check files that users upload to Claude, and it does so before the files are stored. They are available on Enterprise plans and are off by default.